**Stopping a monitor early (TypeScript Agent SDK)**

Cancelling a watch started by the `Monitor` tool before it finishes is done with `TaskStop`, which needs the monitor's background task ID. Some monitors also stop by themselves at the final response of the subagent that called the tool, and those carry `endsWithFinalResponse: true`. The ID is the `taskId` field, delivered with `timeoutMs` in the TypeScript Agent SDK type `MonitorOutput`.

```typescript
import type { MonitorOutput } from "@anthropic-ai/claude-agent-sdk/sdk-tools";

function describe(out: MonitorOutput) {
  console.log(out.taskId, out.timeoutMs, out.endsWithFinalResponse === true);
}
```